**Usage-based Claude Enterprise plans and Team usage credits**

A usage-based Enterprise plan is a Claude Enterprise plan on which usage is billed based on actual consumption. When an organization migrates to one from a Claude Team plan, the usage credits it purchased for the Team plan are not forfeited. Any unused balance rolls over and becomes available on the new usage-based Enterprise plan.